**Paused runs can finish without resuming**

Being paused does not protect a workflow run from ending. In the Claude Managed Agents beta, where a run executes a multi-agent program that the session's agent wrote, a stop by the agent or an archive of the session can close an idle run. Those two causes also apply while a run is working, along with three others: its workflow completing, a failure, and its lifetime passing. Any of these takes a running run to the state named ended.